# Worked example: reading an archived `ServiceAccount` object in the Claude API

An administrator archives the service account `ci-deploy-bot` with the Claude API's Archive Service Account endpoint and wants to understand the object that comes back. The fields of the example response group as follows.

| Group | Fields |
|---|---|
| Identification | `id` (`svac_01SDCCSbTxrXDpWc1phhtcfK`), `name` (`ci-deploy-bot`), `type` (`service_account`), `description` |
| Role | `organization_role` (`admin`) |
| Creation | `created_at`, `created_by_actor_id` |
| Update | `updated_at`, `updated_by_actor_id` |
| Archival | `archived_at`, `archived_by_actor_id` |

**What kind of thing was archived?** A service account is a non-human identity with a name, existing within the caller's organization. The Claude API treats it as a pure identity: name plus organization. Authorization sits on the federation rules that reference it.

**What does the successful response imply about those rules?** It implies that no live (non-archived) federation rule still targeted `ci-deploy-bot` when it was archived. Had one remained, the request would have been rejected with HTTP 400 until that rule was archived or given another service account as its target. An administrator who has archived an issuer will recognize the pattern, since issuer archival is likewise refused with 400 while a live federation rule stands in the way.

**What would a second call show?** Suppose a colleague repeats the same request the next day. The endpoint is idempotent, so the colleague receives the service account again, and `archived_at` still holds the timestamp of the original archival rather than the time of the repeat.